**Q: Care jobs rarely come up when people talk about AI disruption. Am I right that the National Domestic Workers Alliance thinks they should be part of that conversation?**

A: Yes. Alistair Stephenson, Chief Strategy and Impact Officer at the National Domestic Workers Alliance (NDWA), acknowledged to Anthropic that domestic work and care work are not usually the first jobs people think of when discussing AI disruption, and added, "But they should be." He argued that care is one of the fastest-growing and most essential sectors of the economy. In his view it depends on human relationships, trust, judgment, and dignity, which AI cannot replace. He tied this argument to the approach NDWA calls "dignity-driven AI."